**SEP-2149: forming an MCP Working Group**

SEP-2149, the Final Model Context Protocol (MCP) governance proposal created 2025-01-15, lists what a new Working Group (WG) needs. There must be a widely acknowledged concern that requires coordination. A creation pull request goes into `docs/community/<name>/overview.mdx` and needs approval by Maintainers. A charter pull request goes into `docs/community/<name>/charter.mdx` and needs approval from a single Core Maintainer, who should notify all Core Maintainers. CODEOWNERS gates both pull requests. The WG Lead approves the initial member list. The SEP does not reflect changes made after it was finalized.